Research is a Claude capability that conducts multiple searches, covering both a user's connected internal data and the web. Anthropic describes it this way on the page for its on-demand webinar "Claude for Work: Unlocking the power of Claude with research and the Google Workspace integration." How Claude uses Research to run those searches is the first item that the page lists under what attendees will learn.